**Decision guide: where `/demand-draft` hands the choice to a person**

The `/demand-draft` skill in Anthropic's litigation-legal plugin leaves several decisions to a human.

**Did the legal research tool return few or no results for a needed authority?**
The skill instructs Claude to report the result and stop, with no unrequested top-up from web search or model knowledge. A lawyer chooses among a broader query, another research tool, a web search (tagged `[web search — verify]`, to be checked against a primary source), or leaving `[CITE:___]` in place.

**Is the role under `## Who's using this` set to Non-lawyer?**
Then the user is warned that the letter creates a record, can trigger statutes and counterclaims, and may waive privileges or constitute admissions, and is asked whether an attorney has reviewed it.
- *Explicit yes:* sending steps may proceed and the letter can be marked as sent.
- *No:* the skill prepares a one-page attorney brief on the counterparty and dispute, demand and deadline, tone posture, FRE 408 status, flagged privilege and admission risks, what could go wrong and questions to ask. It points to regulator referral services: the US state bar, SRA/Bar Standards Board in England & Wales, or the Law Society in Scotland, Northern Ireland, Ireland, Canada and Australia.

**Is the demand material?**
A heuristic gives a result and a reason, and the user makes the call. Material demands go to `/litigation-legal:matter-intake` with `source: demand-letter` pre-populated; immaterial ones stay in the demand-letters record.

The last two decisions live in `demand-letters/[slug]/checklist.md` under the plugin's config directory, whose sections are pre-send, send mechanics, after send and materiality call. That internal file carries the work-product header, which the outgoing letter must not.